**Q: It's just me and two employees. I figured Claude for small business is aimed at bigger outfits than mine. Is it, and which plan would even fit?**

A three-person company is well within the typical range. Anthropic says most owners using Claude for small business run businesses under ten people, and many of them work solo. On plans, Anthropic recommends Pro for one person and Team for a business with more than one person, so Team is the one suggested for you and your two employees. Both the Pro plan and the Team plan are month to month.